Writing out a complete, believable report just to show Claude a format is unnecessary. A skeleton is enough: a made-up name plus a brief note in each field on what it should hold and, where useful, how long it should be. Anthropic's competitor template asks for a 30-word target and a 50-word target this way:

```text
<strategy>A 30-word strategic response.</strategy>
<overview>A 50-word summary.</overview>
```

In the template itself `<overview>` comes earlier than `<strategy>`, and the company field holds only the stand-in `<name>Rival Inc</name>`.